A cost accountant wants scrap and lost machine time shown in dollars each morning. Her plant has no standard cost for its parts and has never agreed an hourly figure for a stopped machine.

The `daily-production-report` skill in Anthropic's Claude for Manufacturing plugin normally prices scrap and downtime in dollars, with the rate assumption stated. It has two rules for missing cost data.

With no standard cost available, Claude is told to report scrap in units and say it could not be priced. Standard cost is one of the things the skill reads from the ERP (Oracle NetSuite or Infor M3) when one is connected.

With no downtime cost rate, Claude prices scrap only and states that downtime is unpriced.

In each case the report tells the accountant which dollar figure is missing.